**The `ref` field of `validate_repository`**

`ref` is the optional field that selects a branch name or full 40-character commit SHA for `POST /v1/organizations/plugin_marketplaces/validate_repository` in the Plugins API, which is available to Claude Enterprise organizations. The request fails with `400` if `ref` is empty, exceeds 255 characters, includes `..`, or uses any character outside ASCII letters, digits, `.`, `_`, `-`, `+` and `/`. Whether the branch exists is a separate matter. A well-formed value naming an absent branch is accepted, and the returned report has `valid: false` with a `manifest_error` saying that the branch was not found.